**Claude Security plugin: where scans and fixes run**

The Claude Security plugin carries out both a scan and a fix inside the user's Claude Code session, under the user's permissions. It adds no isolation layer of its own. As a result, the scanned repository's `.git/config`, its `.claude/` settings and hooks, and everything else that the session loads from that directory apply as usual, according to the plugin's security policy.